The Zoom plugin's known-limitations reference, in Anthropic's knowledge-work-plugins repository, describes a minimum token validity for Zoom SDK signatures. Zoom may require `exp - iat >= 2 hours`, where `iat` is the token's issue time and `exp` its expiry time. The partner-built plugin's workaround is to set `iat` in the past:

```javascript
const iat = Math.floor(Date.now() / 1000) - 7200; // 2 hours ago
const exp = Math.floor(Date.now() / 1000) + 10;   // 10 seconds from now
```

The result is a short-lived token that still satisfies the validity requirement.